`mcp__{server_name}__{tool_name}` is the convention for a custom tool's fully qualified name in the Claude Agent SDK. The `{server_name}` part is the key you give the server in the `mcpServers` option (`mcp_servers` in Python), and `{tool_name}` is the tool's own name. A `get_temperature` tool registered under the key `weather` becomes `mcp__weather__get_temperature`. When the key includes characters such as `.` or spaces, write each of them as `_` in `{server_name}`. This name is what goes in `allowedTools` to pre-approve calls.